# Tabletop drill: rehearsing an MCP tunnel token exposure

Run this drill with an Owner (Owner or Primary Owner role) and the engineer who runs the stack for a Claude Enterprise MCP tunnel. The facilitator reads each card aloud and compares the team's answer with the expected one.

**Card 1: "A tunnel token was visible during a screen share. There's no sign that anyone copied it."**
Expected: respond anyway. A connect or setup token found where others can read it is sufficient, and so is mere suspicion of a copy.

**Card 2: "What is at stake?"**
Expected: it depends on the kind. Someone who copies a connect token could take requests intended for your MCP servers. Someone holding a setup token can add or revoke a certificate authority (CA) until the token is revoked.

**Card 3: "Pick a response."**
Expected: two checks, in sequence. The team first looks at the tunnel's page for a **Beta** badge, a **Beta token** or an absent **Connect tokens** section; any of these sends them to the research preview tunnel response. Next they ask whether both token kinds or anything else (stored keys, a host, an Owner's account) could be exposed, and if so, check when to respond to a compromise.

**Card 4: "Neither check applies. It was a setup token only."**
Expected: revoke the token, then check the certificates and tokens. Deploying new connect tokens, the final step, belongs only to connect token leaks.

**Card 5: "The check finds a token that no cluster or host uses and no Owner recognizes."**
Expected: that token is unknown. The Owner revokes it and moves to the response for a compromised MCP tunnel.